# Troubleshooting: a Claude Code `PreToolUse` hook didn't stop the tool call

**Symptom.** A `PreToolUse` hook, which runs before a tool call and can block it, was supposed to enforce a policy, but the call went through.

**A `PreToolUse:<tool> hook failed` notice appears with the hook's stderr below it.** This notice means that the hook did not stop the call. For example, a Bash hook that prints `something broke` to stderr and exits 1 shows that line under `PreToolUse:Bash hook failed`. Exit code 1 without valid JSON output is only a non-blocking error, except for hooks whose failure blocks the action. Change the denying branch to `exit 2`. If the stderr text is cut off, enable debug logging and run the hook again to see the rest.

**The shell reports a missing file at the script's path.**

```text
/bin/sh: /path/to/hook.sh: No such file or directory
```

The hook never ran. Correct the script path in the hook's configuration.

**The hook stalled.** A `command`, `http` or `mcp_tool` hook that times out on `PreToolUse` leaves the call to the normal permission flow, unless it is a hook whose failure blocks the action. An Agent SDK callback hook differs: passing its timeout blocks the call. Code Mode also treats `PreToolUse` timeouts differently.

**Prevention.** Look for the `hook failed` notice on the first run of any policy hook. Setting `onFailure: "block"` makes Claude Code block the action when the hook can't start or times out. The field needs Claude Code v2.1.295 or later, and v2.1.328 or later on `mcp_tool` hooks.